**I'm an associate at a firm that uses PointOne, and I'm curious: if I add the PointOne connector to Claude, what can Claude actually look up for me?**

Claude gets access to your own PointOne workspace, meaning the one belonging to the signed-in user. PointOne is an AI-powered timekeeping and billing-compliance platform for law firms, and inside that workspace Claude can do five kinds of lookup and review. It can find clients and matters, review billing guidelines and classification codes, summarize time, check compliance findings that already exist, and view active timers. You could ask Claude to locate a matter, pull up the relevant billing guidelines, and tell you whether a timer is running. What it can reach still depends on your permissions and your firm's settings.